Ordering the tasks on a project board, an engineer at a railway-parts supplier has two cards and no sequence: one for the gateway server that relays the company's outbound web traffic, one for installing the link to claude.ai.

That relay is a forward proxy, and for a Claude Enterprise MCP tunnel its setup comes before the install. There are two exceptions: the forward proxy was already set up for this install, or the engineer is following the procedure to add a host, which copies the first host's files.

The board also needs a card about versions. Images built for a forward proxy must match the release that is being verified. If the engineer built them on a different release, they have to be built again on the verified one.